**Q: The `expires_at` on a member's automatic raise is already behind us, so I take it their limit has dropped back down?**

Don't count on that. In the `anthropic_effective_spend_limits` data source of the Anthropic Terraform provider, `items.auto_raise.expires_at` is the RFC 3339 datetime at which an automatic raise of a spend limit expires, which is the start of the limit's next period. The limit does not change at that exact moment. It keeps the raised amount until Anthropic reverts it some time later. For that reason `expires_at` can be in the past while the raised amount is still in place.